Setting the global dial-in URL for a TSP user in the Zoom Meetings API is a `PATCH` to `/users/{userId}/tsp/settings`, which carries the operation ID `tspUrlUpdate`. An account's own TSP information needs no user ID: `GET /tsp` reads it (operation `tsp`) and `PATCH /tsp` updates it (operation `tspUpdate`). These are three of the eight operations in the TSP tag, as counted in the `meetings.md` reference of the partner-built Zoom plugin in anthropics/knowledge-work-plugins.

```http
PATCH https://api.zoom.us/v2/users/{userId}/tsp/settings
```